**How to detach a Claude Tag Bundle from Slack with curl**

These steps use Detach Bundle, a beta organization endpoint of the Claude API, to take a Claude Tag Bundle off a Slack channel or Slack workspace.

1. Find the Bundle Target identifier. This `btgt_...` value is returned by two other endpoints: Attach Bundle and List Bundle Targets. If the value from Attach Bundle was not saved, List Bundle Targets supplies it. Store it in `TARGET_ID`, and store the Bundle's identifier in `BUNDLE_ID`.

2. Send the request:

```bash
curl https://api.anthropic.com/v1/organizations/claude_tag/bundles/$BUNDLE_ID/targets/$TARGET_ID \
    -X DELETE \
    -H 'anthropic-version: 2026-10-21' \
    -H 'anthropic-beta: experimental-claude-tag-2026-10-21' \
    -H "Authorization: Bearer $ANTHROPIC_API_KEY"
```

The endpoint lists `anthropic-version` and `anthropic-beta` as optional headers. The former is a string, and the latter is an array of AnthropicBeta values. The command above sets them to `2026-10-21` and `experimental-claude-tag-2026-10-21`.

3. Check the reply. Status 200 comes with a `BetaClaudeTagDeletedBundleTarget` object, which is the confirmation that the Bundle is now detached. Its shape, shown with placeholder values, is `{"id": "id", "bundle_target_id": "bundle_target_id", "type": "bundle_target_deleted"}`.

4. Expect a different result if you run the command again. Only the first detach of a Bundle Target gets the confirmation, and a repeat of the same request returns HTTP 404.